League night at a bowling alley is tallied by a Go program in which `claude-opus-5-6` calls a scoring function. The developer's hand-written loop assumes that a reply stopping for tool use always holds something to run, and it appends the results without looking at them.

That assumption has a rare exception. A Claude API response can stop with `tool_use` yet contain no tool call. The results slice is then empty, and appending it would send Claude an empty user message. In the Go SDK, one length check placed after collecting results and before appending them ends the loop instead:

```go
toolResults := []anthropic.ContentBlockParamUnion{}
// fill toolResults from each anthropic.ToolUseBlock in resp.Content

if len(toolResults) == 0 {
    break
}
messages = append(messages, anthropic.NewUserMessage(toolResults...))
```

Checking `resp.StopReason` against `anthropic.StopReasonToolUse` does not replace this guard, since the odd response passes that check.